**Q: What's the checklist for running Claude Managed Agents tools on our own machines? And do we lose memory stores?**

The feature is a self-hosted sandbox, meant for tool execution inside your own infrastructure or VPC. In Claude Managed Agents (beta) it takes three pieces:

1. The self-hosted config: `config:{type:"self_hosted"}`.
2. The key `ANTHROPIC_ENVIRONMENT_KEY`.
3. A running worker, started from the SDK with `EnvironmentWorker.run()` or from the shell with the `ant` CLI:

```
ant beta:worker poll
```

What moves to your side is tool execution, such as bash commands, file operations and code. Memory stores, which give an agent persistent memory across sessions, remain usable on a self-hosted sandbox: the SDK worker syncs a local copy of the store.